Plugin marketplaces can be synced through a self-managed GitLab configuration that an organization admin creates. The Compliance API logs the creation of that configuration as `gitlab_configuration_created`. If an organization admin deletes a self-managed GitLab configuration, the activity feed shows `gitlab_configuration_deleted`, which the following request filters for:

```
GET /v1/compliance/activities?activity_types[]=gitlab_configuration_deleted
```